**Q: Hex codes for headers and totals in the 3-statement-model skill?**

The default palette of the 3-statement-model skill, in Anthropic's anthropics/financial-services repository, assigns one blue fill to each of three elements:

| Element | Fill | Font |
|---|---|---|
| Section headers (IS / BS / CF titles) | Dark blue `#1F4E79` | White bold |
| Column headers (FY2024A, FY2025E, etc.) | Light blue `#D9E1F2` | Black bold |
| Check rows / key totals | Medium blue `#BDD7EE` | Black bold |

IS, BS and CF stand for Income Statement, Balance Sheet and Cash Flow Statement. These colors apply unless the user specifies otherwise or the template has its own color scheme, in which case the template is followed.